**After a worker restart, our compacted Claude Opus 5.5 conversations come back with thinking blocks we'd already stripped. What's the right design?**

Your strip probably lived only in memory. Claude Opus 5.5 has preserved thinking, so the Claude API matches each `thinking` block against the history sent before it, and the same bytes need to go out on every later request, restarts included.

Make the strip a deterministic function of the stored compacted transcript, with a fixed rule: every assistant turn older than the compaction boundary goes out without thinking. If your harness re-derives the transcript from a store that still holds the original thinking, it needs a recorded marker to reach the same result. Without one, the removed blocks return, and restoring a removed block invalidates the thinking produced while it was gone.